A finance engineer needs several SQL steps to run together as one transaction in Redshift, and then wants only the output of the last step. The Amazon Redshift Data API action `BatchExecuteStatement`, documented in the redshift plugin of Anthropic's claude-tag-plugins repository, takes the connection fields plus a `Sqls` array and runs up to 40 statements as a single transaction:

```json
{"Sqls": ["CREATE TEMP TABLE tmp AS SELECT 1", "SELECT * FROM tmp"], "StatementName": "batch"}
```

The response holds a parent `Id`. Calling `DescribeStatement` with it returns a `SubStatements[]` array, in which each statement has its own `Id`: the parent ID with a `:1`, `:2`, ... suffix. To fetch rows, he must give `GetStatementResult` the sub-statement's `Id`. For the `SELECT` above, that is the parent ID followed by `:2`.